An administrator at an architecture firm had to set `CLAUDE_CODE_DISABLE_EXPERIMENTAL_BETAS=1` for everyone because the firm's LLM gateway rejected some pre-release fields. Now every MCP tool loads upfront, and the developers want the earlier behavior back.

On Claude Code v2.1.227 or later, the organization can keep MCP tool search on under this variable through managed settings. The result depends on the connection:

* Through a gateway set with `ANTHROPIC_BASE_URL`, or on a direct connection without the HIPAA configuration, Claude Code keeps sending the tool-search beta header, `defer_loading` tool fields and `tool_reference` blocks.
* On a cloud provider, or signed in through a Claude apps gateway, the override has no effect.
* In a session that gets the HIPAA configuration, the override has no effect and tool search stays off.

The firm uses `ANTHROPIC_BASE_URL`, so the override applies unless a session gets the HIPAA configuration.